The Claude Code security-guidance plugin should be installed on the remote machine when you use an SSH session in the Claude desktop app. Its prerequisites, such as Python on the `PATH`, apply to that remote machine, and the log used to check that its reviews run is there too. A copy on your own computer isn't always enough: the plugin's reviews are hooks, and Desktop doesn't always send a plugin's hooks to the remote machine. After installing remotely, start a new session.